**In Python my Claude browser driver defines `_browser_state`. Which method do I override for that in TypeScript?**

In the TypeScript SDK's beta browser toolset, the required report of open tabs and recent changes is supplied as a constructor option. Pass `browserState` to `super()` as a function returning `{ tabs: [{ tab_id, title, url, active }], state_changes }`. To let callers set the remaining options, type them as `Omit<BetaBrowserToolsetOptions, "browserState">` and spread them in.

```typescript
class MyBrowser extends BetaAbstractBrowserToolset20260801 {
  constructor(
    private backend: Backend,
    options: Omit<BetaBrowserToolsetOptions, "browserState"> = {}
  ) {
    super({
      ...options,
      browserState: () => ({
        tabs: backend.tabs().map((tab) => ({
          tab_id: tab.id,
          title: tab.title,
          url: tab.url,
          active: tab.id === backend.active
        })),
        state_changes: backend.drainChanges()
      })
    });
  }
}
```

`Backend` is your own browser automation wrapper.